Ibrahim, a product manager at a gym chain, has a napkin sketch of a class-booking screen. His engineers keep misreading his static slides, and he wants something they can actually click through before anyone builds it.

Claude Design turns ideas into working interfaces. A user describes what they want, or starts from a sketch or screenshot, and Claude builds an interactive prototype. Ibrahim can begin from his sketch, add a description of how booking should work, refine the prototype until it matches his intent, and then hand it off to his team. Claude Design is available in two places: it works inside any conversation with Claude, and it has a dedicated space at claude.ai/design. He can ask for the prototype in a chat he already has going or open that dedicated space.